**How do I install the Anthropic SDK for Python, TypeScript, Go, C# or Ruby?**

*Our team is split across several languages and we all want to try Claude Managed Agents. What's the install command for each?*

Every one of those five languages takes a single command from its usual package tool:

```bash
# Python
pip install anthropic

# TypeScript
npm install @anthropic-ai/sdk

# Go
go get github.com/anthropics/anthropic-sdk-go/v2

# C#
dotnet add package Anthropic

# Ruby
bundle add anthropic
```

The names differ in small ways that are easy to get wrong. Python and Ruby both use lowercase `anthropic`, the C# package is capitalized as `Anthropic`, the npm package is scoped as `@anthropic-ai/sdk`, and the Go module path ends in `/v2`. Managed Agents is a beta feature, and in the Python SDK its calls sit under `client.beta`.